**Primary Owner email in Add organization (Claude for Government)**

**Primary Owner email**, a field of **Add organization** in the Claude for Government tenant portal, became optional in release 2026.11.12.1. Tenant administrators who leave it blank manage the new organization themselves. The release also redirected low-credit emails: for an organization with no Owner or Primary Owner, they began going to the tenant's administrators, and the Compliance API's `spend_alert.delivered` activity carried `recipient_scope: tenant_admins`.